**What happens to a response file that gets replaced or deleted?**

*If a reviewer overwrites a response in our S3 Case bucket, is the earlier one gone at once? And is retention tunable?*

The earlier one lingers as a noncurrent version. In Enterprise Frontier Safeguards (beta), one setting governs this: `ReviewExpiryDays` in CloudFormation or `review_expiry_days` in Terraform, which you set when deploying the setup file. Use it to keep Safety Cases, Safety Notices and responses beyond the 2,555-day default. After one of those files expires or is replaced or deleted, it stays as a noncurrent version for up to that number of days.

Setting `ReviewExpiryDays` is also the single exception to the setup file's request that you leave the bucket's configuration unedited after deployment. Transcripts are separate and expire after up to 30 days.